# Decision guide: routing responses in a k12-check-for-understanding teacher guide

The teacher guide produced by the `k12-check-for-understanding` skill (in Anthropic's `anthropics/k12-teacher-skills` repository) sends each response on a math check to a next step. The basis for routing is set near the top of the guide, in the 2–3 sentence "Progression & coherence context" callout. That callout states the prerequisite understanding the check assumes, what makes the standard's demand distinctive at this grade, and how that decides between a prior-grade and an on-grade route.

Below each item, the line "✓ Correct answer:" introduces a table headed Response, What it suggests and Suggested next step. Every answer choice gets one row, and its content depends on the kind of response.

- **Is it the correct answer?** Say what the student can now do, per the confirmed focus, and name what extends or advances it.
- **Is it a distractor (a wrong choice) caused by earlier content?** State observably what the student did and label it a prerequisite gap, naming the prior-grade content not yet secure. The next step gives the specific prior standard code and the sub-skill to revisit.
- **Is it a distractor within this grade's demand?** State observably what the student did and label it an on-grade confusion, naming which part of the demand is at issue. The next step is a sub-skill or representation distinct from every other row.

```html
<tr>
  <td>A. [Distractor]</td>
  <td>[What the student did, observably] — prerequisite gap: [prior-grade content not yet secure]</td>
  <td>[The specific prior standard code and the sub-skill to revisit]</td>
</tr>
```

One class-level question remains for the closing "What to look for across responses" box: does a shared pattern point to one prior-grade gap that those students can all be routed to, or are there scattered on-grade confusions that each need different handling? The box answers in 2–3 asset-based sentences grounded in the coherence map.